Microsoft Foundry, Claude Platform on AWS and the Claude API have something in common with Amazon Bedrock, its bedrock-runtime option, and both the Anthropic managed and Google managed forms of Claude Models on Google Cloud. On each of them, supported Claude models such as Claude Opus 5.6 apply a stable feature that settles which thinking blocks from past turns can be reused when your code resends them. Its name is preserved thinking.